**Beta header for project tags?**

*Need the exact string, plus who's allowed to use the feature.*

The beta header value is `ce-project-tags-2026-10-09`. It belongs to the Admin API for project tags, a beta feature that classifies Claude Enterprise usage and cost by labels your organization puts on claude.ai projects. Each project tag pairs a tag key, such as `cost_code`, with a value, such as `CC-4410`, and reports group spend by that value. The feature is for eligible Claude Enterprise organizations. To learn whether yours is one, read "Track spend by cost code with project tags" in the Claude Help Center. A Claude Console organization breaks down cost by workspace with the Usage and Cost Analytics API instead.